**Q: I usually debug Go services with `GODEBUG=http2debug=2`. Fine to do that on our production cma-dispatcher?**

No. Never set `http2debug=1` or `http2debug=2` in `GODEBUG` where `cma-dispatcher` runs with real Claude Managed Agents credentials. With either value, Go writes to standard error every header of each HTTP/2 request the dispatcher sends, values included, plus up to 256 bytes of each body chunk it receives. The environment key, the Kubernetes token (under `preflight`, your kubeconfig's, if it uses one) and work item secrets can reach the log. With `http2debug=2`, received headers and up to 256 bytes of each sent body chunk are written too, which can expose pod tokens, assignment nonces and the start of handed-out work items. While the setting is on, `serve` and `preflight` each log a `level=WARN` line at startup.